**401 `authentication_error` with customer's token. Worked earlier. Why?**

*Claude API, linked billing beta, calling with my customer's OAuth access token.*

That access token has stopped working, for one of three reasons: it expired, a token refresh replaced it with a newer one, or it was revoked. In Claude Platform linked billing, where a customer's Claude organization pays for requests from your app, the remedy is to get a working token onto the request. Check whether you already hold a newer access token for this customer, and if you do, resend the request with the newest one. Otherwise, refresh the OAuth tokens and send the request with the access token that the refresh gives you.